In the Spotify plugin for Claude, one feature is named specifically for Spotify Premium listeners: describing a vibe and getting a personalized playlist made to match it. The marketplace listing on claude.com words it as "Spotify Premium listeners can describe a vibe and get a personalized playlist made to match." Among the abilities in that listing, this is the one attached to Premium.